**Q: We're on Vertex AI today and may add Microsoft Foundry. Do I have to hand-write my own "retry on another model" loop for Claude refusals?**

There's a ready-made option: `BetaRefusalFallbackMiddleware`, which you register on the Anthropic Python SDK client. It is the client-side alternative to the server-side `fallbacks` parameter, the beta feature in which the Claude API itself re-runs a declined request on a fallback model.

That server-side parameter is unavailable on both of your platforms, Vertex AI and Microsoft Foundry, and on Amazon Bedrock too. The middleware is how you get refusal fallback on those three. It is also the route for Claude Platform on AWS, where the situation differs slightly: the docs don't list `fallbacks` for it. The key difference is location, since the middleware is set up on the client and `fallbacks` is sent in the request.